# A conversation between two engineers about retry costs

**Mara:** Our agent calls Claude Opus 5.5 through the Messages API with server tools. After a refusal, I want to retry on Claude Opus 4.8 with the fallback credit beta, which discounts caching the conversation on the second model. Can I trim the tool list first?

**Ilan:** No. To redeem `fallback_credit_token`, the retry has to repeat the prompt, the tools and the thinking blocks exactly as the refused request had them.

**Mara:** Then I resend the identical request with the token.

**Ilan:** Check `fallback_has_prefill_claim` in `stop_details` first. If it's `true` and server tools have already run, the token is good only for a retry that continues the partial response.

**Mara:** How do I continue it?

**Ilan:** Append the refused `content` as one assistant message at the end. Leave out tool calls that have no result, then trim trailing whitespace. The fallback model picks up from there, and the finished server tools aren't run again.

**Mara:** And if I start fresh anyway?

**Ilan:** Any retry that doesn't continue can execute those tools again, and you can be billed for them again.

**Mara:** Does the credit pay for the refusal?

**Ilan:** It reaches only what the first model read from its cache. Suppose that's 100,000 tokens and the fallback model's input price is $5 USD per million. Caching them again costs $0.625 USD without the token and $0.05 USD with it. Read prices differ by model. Everything else is billed normally.

**Mara:** I'll send `fallback-credit-2026-07-01` on both calls.